**`CLAUDE_CODE_SYNC_SKILLS_WAIT_TIMEOUT_MS` in Claude Code**

`CLAUDE_CODE_SYNC_SKILLS_WAIT_TIMEOUT_MS` is a Claude Code environment variable that holds a timeout in milliseconds, with a default of 5000. It works together with `CLAUDE_CODE_SYNC_SKILLS`, which makes Claude Code download the skills enabled for your claude.ai account and requires claude.ai authentication. When a non-interactive `-p` run has that sync switched on, on a machine that hasn't synced skills before, the timeout limits how long the run waits for the skill list. Once the time is exceeded, the first query goes ahead with whichever skills have arrived.

```bash
export CLAUDE_CODE_SYNC_SKILLS="1"
export CLAUDE_CODE_SYNC_SKILLS_WAIT_TIMEOUT_MS="15000"
```